# How to trace a connector export with the Compliance API

A connector is an MCP server that Claude can send files to. These steps use the Claude Compliance API activity feed to establish which connector received a file, at what host, and which bytes were exported.

**1. Request the export activities.**

```
GET /v1/compliance/activities?activity_types[]=claude_file_exported
```

Continue paging until `has_more` is `false`.

**2. Select by destination.** `export_destination` is "connector", "device", "google_drive" or "unspecified". Keep the "connector" records.

**3. Identify the origin.** `claude_chat_id` names the chat if the export originated in one. `claude_file_id` appears only when the file has a stored file record, so a file that exists only inside a session has none.

**4. Read the connector fields.** For connector exports the activity sets `mcp_server_id` (the connector's tagged ID, such as "mcpsrv_01Ab..."), `size_bytes` (the exported file's size in bytes) and `destination_confirmed` (whether the destination confirmed receiving the whole file).

**5. Note the storage host.** `destination_origin` holds a scheme, host and port, such as "https://upload.example.com", and never a path or query. A host that could contain a key or token is swapped for the connector's listed upload host that it matched, such as "*.example.com". If that listed host could contain one as well, "credential-redacted.invalid" appears. Scheme and port survive either substitution.

**6. Match the bytes.** The file itself is never recorded, but `file_sha256` gives the SHA-256 digest of its bytes in lowercase hex. In Python, with `path` pointing to your copy and `activity` holding the parsed record:

```python
import hashlib

with open(path, "rb") as f:
    digest = hashlib.sha256(f.read()).hexdigest()
matches = digest == activity.get("file_sha256")
```

Steps 5 and 6 don't apply to an organization with a customer-managed key, because `destination_origin` and `file_sha256` are not set in that case.